A platform engineer at a weather-data company that uses the Claude Platform wants to load Claude Code activity into the internal warehouse. Before building the pipeline, he wants one command-line request to confirm that his credentials work and to see real output.

The Claude Code Analytics API reports daily per-user metrics such as sessions, commits, and estimated cost by model. Its path is `/v1/organizations/usage_report/claude_code`. With a Console Admin API key, created by an organization admin and stored in the `ANTHROPIC_ADMIN_KEY` environment variable, the cURL request is:

```bash
curl "https://api.anthropic.com/v1/organizations/usage_report/claude_code?starting_at=2025-09-08" \
  -H "anthropic-version: 2026-10-21" \
  -H "x-api-key: $ANTHROPIC_ADMIN_KEY"
```

The key travels in the `x-api-key` header, next to the `anthropic-version` header, which names the API version. The example passes its date, `2025-09-08`, in the `starting_at` query parameter. The organization needs access to the Admin API for this call.